**Is `roles/aiplatform.user` the right role if sessions only call models through the Agent Proxy's Google identity?**

It grants more than model calls need. `roles/aiplatform.user` can also run training jobs, so keep it off the self-hosted Agent Proxy's Google Cloud identity. Create a custom role that contains the `aiplatform.endpoints.predict` permission and grant that role instead. The advice holds for model calls in any project, including one separate from the proxy's own.

If you also block dangerous cloud calls with `SELF_HOSTED_AGENT_PROXY_BLOCK_DANGEROUS_CLOUD_CALLS`, omit the `read-only` type, because predictions on Google Cloud's Agent Platform are sent as `POST`.